# Code review: an `env` block for Claude Code

A teammate on Linux submitted this `~/.claude/settings.json`:

```json
{
  "env": {
    "CLAUDE_CODE_AUTO_COMPACT_WINDOW": "50000",
    "CLAUDE_CODE_AUTO_BACKGROUND_TIMEOUT_MS": "30",
    "CLAUDE_CODE_AUTO_BACKGROUND_WORKER_CHECKIN_SECONDS": "60",
    "CLAUDE_CODE_AUTOMOUNT_ROOTS": "~/mounts;/net",
    "CLAUDE_CODE_AWS_CHAIN_RESOLVE_TIMEOUT_MS": "120"
  }
}
```

**Compact window.** This variable sets how full the context gets before compaction, and the token count must be `100000` or more. The suffixed form `200k` works only on v2.1.304 or later.

**Background timeout.** The unit is milliseconds and the minimum is `2000`, so `30` is too low. The value decides when a foreground Bash or PowerShell command in the main conversation moves to the background, if that is sooner than the command's timeout. It is unset by default.

**Check-in seconds.** Claude Code removed this variable in v2.1.283. Delete the line and use `CLAUDE_CODE_WORKER_CHECKIN_SCHEDULE` instead.

**Automount roots.** These are folders Claude Code skips when looking above the working directory for files such as `CLAUDE.md`, skills and `.mcp.json`, for use when those lookups wait on an automounter (v2.1.323 or later). Paths must be absolute and free of symlinks, and no shell expands `~` in a settings file. Unix uses `:`, while `;` belongs to Windows.

**AWS timeout.** `120` milliseconds is far below the `60000` default. The author wanted more time for SSO with MFA through `aws-vault` before `AWS default-chain credential resolve timed out` appears. The variable covers Amazon Bedrock, Claude Platform on AWS and the Mantle endpoint, from v2.1.207.

The corrected block:

```json
{
  "env": {
    "CLAUDE_CODE_AUTO_COMPACT_WINDOW": "200000",
    "CLAUDE_CODE_AUTO_BACKGROUND_TIMEOUT_MS": "30000",
    "CLAUDE_CODE_AUTOMOUNT_ROOTS": "/home/you/mounts:/net",
    "CLAUDE_CODE_AWS_CHAIN_RESOLVE_TIMEOUT_MS": "120000"
  }
}
```